So that Bash, Read and other tools could open an image that an MCP tool returned, Claude Code 2.1.283 began saving such images to a file too. The release also made it easier to browse MCP tools and spot the ones an organization has blocked. Blocked tools carry a warning icon, more tools fit on screen at one time, and both page keys and mouse scroll through them. These display changes are in the tool list of the `/mcp` command.